"Show me the slowest API calls in the last hour" is the kind of request a developer can put to Firetiger telemetry from inside Claude Code. Such questions are answered by querying traces, logs and metrics with SQL. The Firetiger plugin, which connects Claude Code to Firetiger's MCP-powered platform, offers this through its `/firetiger:query` slash command.